**Tool or hook: intended uses in the Claude Agent SDK (Python)**

A tool is the right primitive for a capability that the agent needs, such as searching company news or saving a note, because the model calls a tool when it decides to. A hook, which is a Python callback that the Claude Agent SDK fires on lifecycle events, suits four kinds of work: guardrails, context injection, audit logging and blocking dangerous operations. The Agent SDK workshop's guided demo shows context injection: its hook on `UserPromptSubmit` adds memories from previous sessions before each user message goes to the model.